**Zero data retention and individual CVP grants**

Zero data retention cannot be obtained for access that a person holds individually in Anthropic's Cyber Verification Program. Everything sent under such a grant is kept and monitored, since the rule covers all traffic and not a selected portion of it. This condition is the Monitoring requirement, one of the terms listed under Defense Access for Individuals.